**After a key change on our self-hosted Claude Managed Agents deployment, I pasted the new key set into the Keycloak identity provider. Done?**

Two things remain. The key set lives in two places in the realm, and both need the new set at once. One is the **JWT Authorization Grant** identity provider, where the set is pasted into **Validating public key**. The other is the deployment's client, where it's imported on the **Keys** tab as a **JSON Web Key Set**.

After you replace it in both, open that client's **Settings** tab and click **Save**. If you skip the save, a key that was removed from the set can keep working.